"It worked on everything I tried," a senior engineer says in a review of why her library's Claude-based book finder failed for patrons. She had typed in a couple of tidy queries of her own and thought that it looked good enough.

Her experience is a common trap for engineers at any level. It feels natural to write a Claude prompt, test it once or twice with one's own inputs and move on. The trouble is that developers can't predict all the ways users will interact with a prompt, so something that seems perfect in limited testing might fail completely under real-world usage patterns.

For a serious application, the way out is prompt evaluation: running the prompt through an automated pipeline that scores it across a variety of inputs, then improving it from that data.